Whoever holds a Microsoft Foundry API key can send requests to Claude through the Foundry resource it belongs to, which is why the key must stay out of version control and out of public view. To use it, you have two routes. With an Anthropic SDK, hand the key to the client. With direct HTTP requests, put it in a header, choosing either `x-api-key` or `api-key`.